# Routing Prompting Questions in a Team That Builds on Claude

A technical lead who fields prompting questions can sort most of them by asking what kind of knowledge is needed. Three requests from one week illustrate the sorting.

The first came from an engineer tuning a prompt for one of Claude's latest models. Model-specific tuning guidance for those models is in Anthropic's "Prompting best practices", so the lead sent this link:

```
https://platform.claude.com/docs/en/build-with-claude/prompt-engineering/claude-prompting-best-practices
```

The same page answers questions about Claude prompting techniques such as role prompting, XML structuring or prompt chaining, since it covers all of them.

A product designer made the second request. She wanted to get better at prompt writing as a general skill, apart from techniques particular to Claude. That broader craft is the subject of the blog post on best practices for prompt engineering:

```
https://claude.com/blog/best-practices-for-prompt-engineering
```

The third request asked which prompting technique would fix a missed success criterion, meaning one of the standards that the team had set for its use case. Here the lead checked scope before recommending any reading. Anthropic's prompt engineering guide focuses on success criteria that are controllable through prompt engineering, and not every criterion is best solved that way. The missed target turned out to be latency, which can sometimes be improved more easily by choosing a different model, so the lead suggested examining that option as well.